It is late on a Friday at a concert ticketing startup. The seat-map assistant's install was pointed at a new credential a while ago, and the replacement pods still aren't reporting as healthy. The on-call engineer needs a safe way to stop for the night.

For pods in a Helm install of a Claude Enterprise MCP tunnel, Ready means connected to Anthropic. Pods that don't reach it after `tunnel.connectTokenSecret` was changed haven't made that connection. This value names the Kubernetes Secret that holds the tunnel's connect token.

To back out:

1. Keep the old connect token, and make sure the Owner doesn't revoke it.
2. Set `tunnel.connectTokenSecret` back to the old Secret name, recorded before the switch.
3. Apply that change.

This fallback depends on the old token being active. After an Owner has revoked it, don't roll back to a revision that names an old Secret.